`apply_change` and `apply_write` are the tools in Toffu, a Claude marketplace plugin for marketing, that carry out a change. Each call runs one stored proposal, meaning a change previously saved by a `propose_*` tool. According to Toffu's listing, the apply call is itself the confirmation: the client makes it after showing the user the preview, and Toffu's server runs nothing it was not asked to apply.